**Q: Okay, so once the LSEG basis workflow knows which bond is cheapest to deliver, what does it actually do with it? I'm curious where the gross and net basis numbers come from.**

A: In the LSEG Financial Analytics Plugin's `/analyze-bond-basis` command, the third step prices the cheapest-to-deliver (CTD) bond. Claude is told to call `bond_price` on the CTD identifier that `bond_future_price` returned in the step before. From the `bond_price` result it extracts the clean and dirty price, yield, duration, DV01, accrued interest and coupon. The command then has Claude compute four figures: gross basis, invoice price, carry and net basis. The gross and net basis later appear in the basis calculation table of the final report.